**`plugin_marketplaces.retrieve`, `update` and `list`**

`client.beta.organization.plugin_marketplaces` is the beta resource for an organization's plugin marketplaces in the Anthropic Python SDK. `retrieve(marketplace_id, **params)` sends GET and `update(marketplace_id, **params)` sends POST to /v1/organizations/plugin_marketplaces/{marketplace_id}, and each returns a `BetaPluginMarketplace`. `list(**params)` sends GET to /v1/organizations/plugin_marketplaces and returns `SyncPageCursor[BetaPluginMarketplace]`. The SDK lists no create or delete method for plugin marketplaces.

```python
# client is an SDK client; the dicts hold request parameters
marketplaces = client.beta.organization.plugin_marketplaces
marketplaces.list(**list_params)
marketplaces.retrieve(marketplace_id, **retrieve_params)
marketplaces.update(marketplace_id, **update_params)
```